**Q: How much time did SuperLawyer save lawyers overall?**

According to Anthropic's case study on Law&Company, the South Korean maker of the Claude-powered legal assistant SuperLawyer, the tool helped lawyers increase their efficiency 1.7x, saving 25 minutes per hour of work. Across all the legal teams using it, the case study puts the total at over 2.3 million collective work hours saved in the first 180 days. The first figure describes the gain per hour of a lawyer's work, and the second is a combined total over that specific period. The time in question is mostly the legal research and document preparation that SuperLawyer was built to reduce.